**The sign-off dialog**

The sign-off dialog is part of the live pane in the code-modernization plugin for Claude Code. It opens with the command `/modernize-sign [name, role]` or with the **sign the brief** button. The dialog fills in the approval block of the brief with three things: who approved, when, and whether the approval covers Phase 1 or the full plan. Nothing else in the file is changed.